**Why waiting for idle can stall a Managed Agents custom tool call**

A client that holds every custom tool call until the session goes idle may wait a long time or forever, because a Claude Managed Agents (beta) session remains `running` as long as other work is left. The `session.status_idle` event for a given call might arrive late or not at all. The signal to act on right away is the `evaluated_permission` field of the `agent.custom_tool_use` event, whenever that field is present. Execute the tool and reply with `user.custom_tool_result` for `allow`, reply with `user.tool_confirmation` for `ask`, and leave the tool unrun for `deny`.